The Claude Sonnet 4 migration path to Claude Sonnet 5.6 serves more than one starting model. Its steps also apply to earlier Sonnet models, such as Claude Sonnet 3.7. Messages API code on those older models therefore prepares for the same changes on Claude Sonnet 5.6: thinking that is always on, and errors for thinking budgets, sampling parameters, prefill, and forced tool use.